**Minimum iOS version for Claude?**

*My iPhone is still on iOS 17. I assumed any recent version would be fine for the Claude app. Is it?*

It isn't. Claude for iOS supports iOS version 18.0 and above, so iOS 17 falls below the supported range. An unsupported iOS version is also one reason the app may not appear when you look for it in the App Store. On a phone running iOS 18.0 or later, you can search the App Store for "Claude by Anthropic" and select "Get" to download it, provided the device and your region are supported too.